A synced Claude Code plugin that your organization requires is marked in `claude plugin list --json` with `requiredByOrganization` set to `true`, starting in Claude Code v2.1.335. A different marker, available from v2.1.285, identifies plugins that loaded and declare `userConfig` options in their manifest. Its absence doesn't prove that a plugin has no options, since it is also omitted when loading failed. That marker is `hasUserConfig`.

```bash
claude plugin list --json
```